**Deprecated values: `inferenceGatewayAuthScheme`, header maps and `ask-session`**

`inferenceGatewayAuthScheme` had two values deprecated for third-party (3P) deployments in Claude Desktop v1.40609.0 (2026-08-27). For `sso`, the replacement was `inferenceCredentialKind: "interactive"`; for `auto`, the fix was to remove the key, since `bearer` is the default. Header maps written as strings or lists in `inferenceCustomHeaders`, `otlpHeaders`, `otlpResourceAttributes` and `bootstrapHeaders` were to become JSON objects. The tool-permission value `ask-session` was to become `ask` in `builtinToolPolicy`, `managedMcpServers[].toolPolicy` and `orgPluginSettings[].tools[].permission`. All of these older values stayed accepted until October 7, 2026, 12:00 PM Pacific Time.